A raw frame from the Zoom Video SDK can have a rotation of 0, 90, 180 or 270, and code learns which by calling `GetRotation()`, which returns an `unsigned int`. The frame's dimensions come from `GetStreamWidth()` and `GetStreamHeight()`, also `unsigned int`, and its timestamp from `GetTimeStamp()`, whose return type is `unsigned long long`. All four are methods of `YUVRawDataI420`, as documented for Windows in the partner-built Zoom plugin of anthropics/knowledge-work-plugins.